`CMA_SANDBOX_WORKSPACE_KEEP` sets the idle cleanup limit for self-hosted Claude Managed Agents on Docker Compose, meaning how long an idle session keeps its `/workspace` files. During a rollback it is set to `0` in `.env`. To turn cleanup back on, edit the running release's `.env` and put in the value that you wrote down. If you added the line only for the rollback, delete it instead. Once no session is running, apply the change from that release's Compose directory:

```bash
docker compose up --build -d
```